A first-year graduate student in a neuroscience lab has a project idea but can't tell which parts of it she must commit to now and which she can leave open until the early experiments come in. Anthropic's knowledge-work-plugins GitHub repository has guidance for this. Its Bio-Research plugin includes a skill called scientific-problem-selection, and one of that skill's reference files, "Skill 4: Parameter Fixation Strategy," helps scientists decide strategically which parameters of a project to fix and which to keep flexible. Parameters here are the choices that define a project, such as the organism, the question or the method. The file is at `bio-research/skills/scientific-problem-selection/references/04-parameter-strategy.md`, and the plugin can be used with Cowork or installed directly in Claude Code.